Writing an AI collaboration policy based on one's own values, drawing up guidelines for responsible AI use in study and at work, and building a framework to keep growing in AI Fluency are three abilities that one Claude Academy lesson aims to give students. A further aim is understanding the role of "the human in the loop," the person who steers AI interactions. These four goals belong to Lesson 5 of AI Fluency for Students.